**Seventeen computer actions, one block type each**

Seventeen computer actions have their own tool use block type in the Claude beta Messages API. Three involve the keyboard: key, hold key and type. Five are clicks: left, right, middle, double and triple click. Six more concern the pointer and scrolling: cursor position, mouse move, left mouse down, left mouse up, left click drag and scroll. Wait, screenshot and zoom finish the list. Types such as `BetaComputerScrollToolUseBlock` and `BetaComputerScreenshotToolUseBlock` together form the union `BetaComputerToolUseBlock`.